`OutputConfig::new().effort(EffortLevel::High)` and `ThinkingConfigAdaptive::new()` are values for optional Claude API request parameters in the Anthropic Rust SDK (beta). The first goes to `.output_config()` and sets the effort level, and the second goes to `.thinking()`. Along with `.system()`, these methods join the same builder chain as the other parameters:

```rust
let params = MessageCreateParams::builder()
    .model(Model::ClaudeOpus5_6)
    .max_tokens(1024)
    .messages([MessageParam::user("Hello, Claude")])
    .system("Be brief.")
    .thinking(ThinkingConfigAdaptive::new())
    .output_config(OutputConfig::new().effort(EffortLevel::High))
    .build();
```